To annotate ATAC-seq consensus peaks (the peaks merged across replicates) after a pipeline run, a short R script imports the BED file into `peaks` and stores the annotated result in `peakAnno`:

```r
library(ChIPseeker)
library(GenomicRanges)
peaks <- import("consensus_peaks.bed")
peakAnno <- annotatePeak(peaks, TxDb = TxDb.Hsapiens.UCSC.hg38.knownGene)
```

Two libraries are loaded first, `ChIPseeker` and `GenomicRanges`. The script is the downstream analysis example for nf-core/atacseq 2.1.2 in the bio-research plugin, part of anthropics/knowledge-work-plugins.